**Drawing the line between a batch and a quick look**

Venue contracts arrive at a concert-promotion company sometimes singly and sometimes fifty at once. The developer wants parallel reading for the big piles without paying for a crowd of agents on a single document.

Dynamic workflows in Claude Managed Agents (beta) let the agent start a workflow run, a background program that runs many agents and combines their results. Every agent in a run uses tokens, so runs belong only on tasks that need them. The agent makes the choice, and the system prompt guides it by naming both the tasks that call for a run and the small ones to do directly:

```text
You review contracts. When you're asked to review more than a few contracts, start a workflow run that reads them in parallel and combines the findings. Review one or two contracts yourself, without a run.
```

Workflows require `multiagent.type` set to `"multiagent_20261001"`, which isn't available on Amazon Bedrock.